**Q: Zoom Contact Center SDK on iOS: what's the main entry object, and which types go with it?**

According to the `contact-center/ios` skill in the partner-built Zoom plugin for Claude, the manager object of the Zoom Contact Center SDK for iOS is obtained like this:

```
ZoomCCInterface.sharedInstance()
```

Two types appear beside it in the skill's summary of the SDK surface. The context type is `ZoomCCContext`, and items are represented by `ZoomCCItem`. Both come up again in the skill's hard guardrails, which tell an app to set `ZoomCCContext` before channel operations and to use item-based initialization for channels. The skill is published in Anthropic's `anthropics/knowledge-work-plugins` repository on GitHub.